**Q: Why does every streaming example for Claude's SDK tool runner have two nested loops? A normal stream needs only one.**

One run of the tool runner can involve several API calls. The tool runner is a beta SDK helper that runs your tools when Claude calls them and manages the request/response cycle. With streaming enabled, each iteration of the runner yields a stream object, and you iterate that object for events. The outer loop therefore advances one turn (one API call) at a time, while the inner loop reads that turn's events so you can process the response incrementally. In Python, where `runner` was created by `client.beta.messages.tool_runner(...)` with `stream=True`, the shape is:

```python
for message_stream in runner:      # one per turn
    for event in message_stream:   # events within that turn
        print("event:", event)
```